**`<frontend_aesthetics>`: purpose and four focus areas**

Inside the `<frontend_aesthetics>` tags sits a sample system prompt that Anthropic offers for better frontend design from models such as Claude Opus 4.5 and Claude Opus 4.6. It begins by naming the tendency it is meant to counter:

```text
You tend to converge toward generic, "on distribution" outputs. In frontend design, this
creates what users call the "AI slop" aesthetic. Avoid this: make creative, distinctive
frontends that surprise and delight.
```

After that opening, the prompt lists four areas for Claude to focus on: typography, color and theme, motion, and backgrounds. Each area gets its own bullet of instructions.